The editor of a crossword-clue generator wants a small label beside each clue saying which Claude model wrote it. Her developer has been printing the model name from the app's configuration, which is wrong whenever the request was declined and a backup model answered.

The app uses client-side fallback, the beta SDK middleware that retries a refused request on fallback models from the developer's list. With that middleware in place, the model requested is not always the one that produced the reply, so the configuration is the wrong place to look.

The response holds the answer. Its `model` field and its `fallback` blocks show which models ran. The developer should read both from each response and build the label from them. The same two items are a first thing to inspect when debugging, since they reveal whether the fallback models were used.